**An old custom image in a geospatial team's registry**

Months ago, a mapping company built its own sandbox image with terrain-processing tools for self-hosted Claude Managed Agents on Kubernetes. The team now wants its agent to receive survey files and return rendered tiles, and an engineer proposes leaving the custom image alone because its tools haven't changed.

That plan would break the deployment. Moving files in and out of sandboxes is called copying, and it belongs to the Files API, in preview on self-hosted servers. Before copying is turned on, every sandbox image has to be built with the scripts and the `ant` version found in the release's archive. Custom images are not exempt. If an earlier image remains in use, new sandbox pods can't run any session, whether or not that session uses files. The team rebuilds the terrain image first and enables copying afterward.